**Q&A: The 42Crunch API Security Testing plugin for Claude Code**

*I'm pretty new to Claude Code and I keep finding out about security holes in my APIs way too late. Is there anything in the Claude marketplace that helps me spot them while I'm still building?*

Yes. The Claude marketplace lists a plugin called 42Crunch API Security Testing, which automates API security directly in Claude Code. Its stated aim is to catch API security issues during development. The listing's tagline puts it this way: "Catch API security issues during development: audit, scan, remediate, validate with AI guardrails in Claude Code." That matches your situation, because the plugin is meant to do its work in Claude Code while the API is being built.

*The 42Crunch plugin for Claude Code only reports problems and leaves the fixing to me, right?*

No, it also fixes them, according to its Claude marketplace listing. The listing names three things that 42Crunch API Security Testing does. It automatically audits OpenAPI specs, the files that describe an API. It detects vulnerabilities aligned with OWASP API Security risks, a published set of API risk categories, and the listing names two of these in particular: BOLA (broken object level authorization) and BFLA (broken function level authorization). It then applies AI-powered fixes. Detection is therefore one part of the advertised job, alongside the audit of the spec and the repair.

*I've run security reviews for years, and my team now writes much of its API code with AI help. Am I right that 42Crunch's Claude Code plugin is meant as a repeating cycle for that kind of work and not a single check?*

You are right. The 42Crunch API Security Testing plugin for Claude Code is designed for AI-assisted development workflows, and it provides what its Claude marketplace listing calls continuous guardrails. These come from a four-step loop, written in the listing as audit->scan->remediate->validate: the plugin audits, scans, remediates (fixes what was found) and then validates. The listing says that this loop ensures APIs meet enterprise security standards before deployment. That outcome is the listing's own claim about the plugin.